**Spans from Claude Desktop on 3P? We need model calls and tool runs in our observability stack.**

Use traces. Claude Desktop on third-party (3P) can export session activity to your organization's own OpenTelemetry collector, and traces are one part of that export. They give you spans, the OpenTelemetry records of individual operations, for two kinds of work: model requests and tool executions. That matches both items you listed.

Traces are in beta. They travel through the OpenTelemetry export, which is off until you set it up and which runs independently of the telemetry that the app sends to Anthropic. If your question later turns to cost, the export has a separate beta part called tags, which shows what work costs by a tag that you define.